A key created in one Claude Enterprise organization sends a Plugins API read with `organization_id` set to a neighboring organization and gets `404` back. The ID may be perfectly valid. This status is what any key without the ability to read linked organizations receives when it names an organization that is not its own. Two scopes are always held to their home organization in this way, for reads and for writes alike: `read:plugins` and `write:plugins`.